**Worked example: a founder without a lawyer**

A founder of a small US company installs the product-legal plugin from anthropics/claude-for-legal and runs its setup interview, the cold-start-interview skill. Asked who will use the plugin, she picks "non-lawyer without regular attorney access."

The skill has Claude describe how it will handle consequential steps for her. Before clearing a launch, publishing a marketing claim or approving a claim for external use, the plugin will pause, ask whether she has reviewed the step with an attorney, and put together a short brief so that the conversation with the attorney is fast.

It also gives the reason. The plugin is good at research, organization and structure, but licensed legal judgment about her specific situation is something a tool can't give. In the skill's words, "A few hours of a lawyer's time at the right moment is usually cheaper than the mistake."

Because she has no regular attorney, the script adds ways to find one. The fastest starting point it names is the referral service of the professional regulator, which for her is the state bar. Had she been in England & Wales it would be the SRA or Bar Standards Board; in Scotland, Northern Ireland, Ireland, Canada or Australia, the Law Society; elsewhere, the jurisdiction's equivalent. The skill says many offer free or low-cost initial consultations. As a small business owner in the US, she is also pointed toward local law school clinics and SCORE mentors. An individual would be directed to legal aid organizations, which cover many practice areas.